Which public-looking URL will Claude use for a login server that lives at `https://sso.example.corp:8443`? A developer at a catering company, working on a menu-planning MCP server in Claude Enterprise, guesses that it ends in `:8443` and that the login server needs a connector of its own. Both guesses are wrong.

The authorization server needs a route in the MCP tunnel, whichever OAuth method is chosen: Tunnel OAuth configuration and split metadata both depend on it. The route's name plus the tunnel domain, shown on the tunnel's page in claude.ai, forms the tunnel hostname. A route named `auth` produces an address such as:

```
https://auth.abc123.tunnel.anthropic.com
```

The URL has no port, even though the internal address has one. The route needs no connector either; the Owner adds a connector for the MCP server.